**Claude Opus and Claude Sonnet together on the Google Cloud advisor list**

Claude Opus and Claude Sonnet supply ten of the models that the advisor tool lists on Claude Models on Google Cloud (Anthropic managed), for the Messages API in beta. The Opus entries are Claude Opus 4.6, 4.7, 4.8, 5, 5.5 and 5.6, and the Sonnet entries are Claude Sonnet 4.6, 5, 5.5 and 5.6. The advisor tool gives an executor model mid-generation guidance from a higher-intelligence advisor model.